A workspace leaves the Enterprise Frontier Safeguards (EFS) beta when either of two cards is chosen on its Data retention page in the Claude Console. One is **Legacy ZDR**, short for Legacy Zero Data Retention. The other can switch Anthropic Human Review on again, and it may be unselectable until the organization's policy for new workspaces is changed. That second card is labeled **Anthropic managed**.